**`pipx` as an alternative to `uvx` in Agent Skills**

`pipx` runs Python packages in isolated environments and can power one-off commands in an Agent Skill, which are commands placed directly in the `SKILL.md` instruction file. It is a mature, reliable alternative to `uvx`, although `uvx` has become the standard recommendation. `pipx` does not come with Python and must be installed separately, and it has broader availability through OS package managers.

```bash
apt install pipx
brew install pipx

pipx run 'black==24.10.0' .
pipx run 'ruff==0.8.0' check .
```